**Q: When I launch Claude Code with `--agent`, can the agent start working immediately without me typing a first message?**

Yes, with the `initialPrompt` field in the agent file's frontmatter. When the agent runs as the main session agent, through the `--agent` flag or the `agent` setting, Claude Code submits that text automatically as the first user turn.

```yaml
---
name: repo-auditor
description: Audits a large repository and reports what it finds
initialPrompt: Audit this repository and report what you find.
---
```

Commands and skills in the text are processed. If you supply a prompt of your own as well, `initialPrompt` is placed in front of it. Claude Code ignores the field for subagents that come from plugins.